**`match.claims` values are strings**

`match.claims`, part of a federation rule's match conditions in the Claude API, compares `{claim: value}` pairs exactly against the top-level claims of a verified JWT. It can match only string-valued claims. For that reason, IDs made entirely of digits are quoted when sent to Create Federation Rule (`POST /v1/organizations/federation_rules`):

```json
"claims": {
  "repository_id": "123456789",
  "repository_owner_id": "987654321"
}
```

A claim whose value is not a string needs `match.condition` instead, which takes a CEL expression over the `claims` variable.